**Replace IP Allowlist**

Replace IP Allowlist is an endpoint in the Claude API beta reference that swaps an organization's IP allowlist for a new list in one atomic write.

```
POST /v1/organizations/ip_allowlist
```

Because the request replaces the list, any range that it leaves out is removed. The call changes only the list: it does not turn enforcement of the allowlist on or off.